The two-person IT team at a construction company keeps discovering Claude Enterprise accounts that were added directly rather than through the company sign-in system. They want help finding these, but they want a person to sign off before any access changes.

Twine Security's AI digital employee, Alex, works that way. Alex uses the Claude Compliance API to bring identity governance to Claude Enterprise. It maps who has access and which roles, groups, and connectors each person holds, and it flags risks such as accounts provisioned outside the identity provider, the system that manages staff logins. Remediation is routed for human approval.

Setup begins with the Primary Owner, who alone can enable the Compliance API from Organization settings > API. The team clicks "+Create key" under Keys as an Owner or Primary Owner, then uses the Twine Security setup guide to connect.